A freight broker's backend posts a customs lookup result for a multistep shipment process and receives a 400. The process had already delivered its answer moments earlier.

The process is a workflow run in Claude Managed Agents (beta, header `managed-agents-2026-04-01`) with async tools. A run's thread obeys the rules for a subagent's thread and adds two. First, any stop other than the budget fails the thread, ends its scripts, and closes its open calls, including those waiting on the developer's application. Second, when the server accepts the thread's result, it ends the thread's scripts and closes their calls as well.

The broker met the second rule. The lookup call was closed when the result was accepted, and a result sent for such a call can return 400 once the server has archived the thread. The backend should expect that response for late results.